**Why per-member grants do not cover Claude in Slack channels**

An organization that has already granted access member by member will find that little of that setup passes to Claude in Slack channels. Model access settings and the role capability remain in force, but channel-scoped access is new, and the earlier per-member grants cannot stand in for it. Administrators therefore configure the feature from the start for the channels receiving it. The feature in question is Claude Tag, a beta on the Team and Enterprise plans.